Showing a message without starting a turn, pausing a tool call for a decision, and changing the spinner are all things an extension to Claude Code's interface may need. For the first, Claude Code can display a toast, status line, or log line on request. For the second, it offers a question dialog that holds the tool call until the user decides. For the third, Claude Code's own rows can be redrawn. These options, along with drawing in a pane or a band, are available to a Claude Code mod.